Students like the study cards that a geology flashcard app generates, and the monthly bill is within plan. The app displays nothing except the finished cards. The only wish on the developer's list is for them to appear sooner, and she wonders whether to start changing how Claude reasons.

Thinking, Claude's reasoning ahead of an answer, can be left alone here. By default, Claude thinks when a request calls for it, and the response omits the text of that thinking. That default suits an app that shows only answers and is satisfied with their quality and cost.

Her actual goal points to a different Claude Platform feature. Fast mode is the one to use when the same response should be written sooner. Adjusting thinking makes sense for other aims, such as seeing how Claude reached an answer or fixing shallow replies to hard questions.